You can sign out of the `ant` CLI for the Claude API without losing the organization and workspace that you picked. Those settings stay with the active profile, the one used when a command names none, while its stored credentials are removed. Plain `ant auth logout` does this. If the goal is to leave nothing behind, so that all profiles, their settings and their credentials are gone and the tokens are revoked on the server, add the `--all` flag.